**What does `Path contains ".."` mean? I got it while checking my Claude Code plugin marketplace.**

That message comes from `claude plugin validate`, and it means a plugin entry in your `marketplace.json` has a relative `source` with `..` in it. Claude Code reports such an entry as invalid. For a path pointing up to a plugins folder, the message begins `Path contains "..": ./../plugins/my-first-plugin`.

Relative paths are written from the marketplace root, the directory that contains `.claude-plugin/`, so you don't need `..` to leave `.claude-plugin/`. Change the value to `"./plugins/my-first-plugin"` and validate again:

```bash
claude plugin validate ./my-marketplace
```

If the plugin really lives outside the marketplace directory, give the entry a source object, such as a `github` source, instead of a relative path.